On the dashboard of an agricultural equipment marketplace, each follow-up from Anthropic is nested beneath the investigation that it concerns. One follow-up has vanished from view because it links to no investigation at all.

In Enterprise Frontier Safeguards (beta) on Claude Platform, these follow-ups are Safety Notices, and the investigations are Safety Cases. A notice about particular cases names their `rvc_` IDs in `case_ids`, possibly several. A notice with `"case_ids": []` addresses the organization as a whole, so the dashboard needs a top-level area for it.

The developer can size that area from the `message` field, which holds the wording of the request, warning, or question and tops out at 2,000 characters. It never quotes a Transcript, the readable copy of a prompt and Claude's response, so reviewers who need the conversation open the Transcript separately.